In-code creation, meaning calls to `$client->beta->agents->create` and `$client->beta->environments->create` in the Anthropic PHP SDK, provisions Claude Managed Agents resources from a program. It is intended for situations where provisioning must be programmatic; the recommended route otherwise is version-controlled definition files synced with `ant apply`. When a production system does create resources from PHP, the create call belongs in setup code. It does not belong in the request path, the code executed for each request, which should only use the stored ID to start sessions.